**Eighteen models, five families: the advisor tool's roster on Google Cloud**

With Claude Platform's advisor tool, a faster and cheaper executor model asks a higher-intelligence advisor model for a plan or course correction partway through generation, then carries on with the task. On Claude Models on Google Cloud (Anthropic managed), developers get this feature through one interface, the Messages API, and its status there is beta. Claude Managed Agents has no listed advisor availability on that platform, although it does on the Claude API and on Claude Platform on AWS.

Eighteen models are listed for the advisor tool on Google Cloud, and they are easiest to learn by family.

*Opus* contributes six: Claude Opus 5.6, Claude Opus 5.5, Claude Opus 5, Claude Opus 4.8, Claude Opus 4.7 and Claude Opus 4.6.

*Sonnet* contributes four: Claude Sonnet 5.6, Claude Sonnet 5.5, Claude Sonnet 5 and Claude Sonnet 4.6.

*Haiku* has two entries, Claude Haiku 5.5 and Claude Haiku 4.5.

*Fable and Mythos* appear in matching versions. Claude Fable 5.2, Claude Fable 5.1 and Claude Fable 5 are listed, along with Claude Mythos 5.2, Claude Mythos 5.1 and Claude Mythos 5.

Claude Mythos Preview is absent. It is listed for the advisor tool on the Claude API, and it is the one model that separates that platform's Messages API list from the Google Cloud list.

A place on the roster does not lift data retention rules. Claude Opus 5.6 is a Covered Model, a class that requires 30-day data retention unless the organization qualifies to use it with zero data retention. The rule also holds when the Covered Model acts as advisor, and the request fails if the organization or workspace does not meet it.